**I keep hearing about "skills" in Claude. Weren't those brand new in the December 18, 2025 announcement?**

No, they came earlier. Anthropic introduced skills in October, and the December 18, 2025 announcement was an update that built on them for organizations and partners. A skill is a way to teach Claude a repeatable workflow tailored to how a person works. What arrived in December was organization-wide management for admins, a directory of partner-built skills, and the publication of Agent Skills as an open standard.